**Corrections to an onboarding wiki entry about Claude Opus 5.5**

A new hire drafted four sentences for the team wiki about Anthropic's references for Claude Opus 5.5, a legacy model that is still available. The reviewer corrected each one.

> "Aliases are explained on the Model deprecations page."

That page gives lifecycle status and retirement commitments. For the workings of model IDs, aliases and pinned snapshots, link to "Model IDs and versioning" in the Claude Platform docs: https://platform.claude.com/docs/en/about-claude/models/model-ids-and-versions.

> "The versioning page is where we check when `claude-opus-5-5` retires."

This is the same mix-up in reverse. The two pages divide the work: versioning explains identifiers, and deprecations reports where each model stands in its lifecycle and what Anthropic has committed to about its retirement. For Claude Opus 5.5, retirement is not sooner than September 22, 2027.

> "Safety evaluations are in the system prompt."

The right document is the system card. It holds the safety evaluations for Claude Opus 5.5 along with the decisions about deploying it. Its host is anthropic.com, at https://www.anthropic.com/claude-opus-5-5-system-card.

> "The published system prompt is the Claude Opus 5.5 prompt."

The sentence omits where the prompt applies. Write that it is the system prompt Claude Opus 5.5 uses on claude.ai and in the Claude apps.

The reviewer proposed this replacement text: "For Claude Opus 5.5, use Model IDs and versioning for identifier questions, Model deprecations for status and retirement, the system card for safety evaluations and deployment decisions, and the published system prompt to see what the model uses on claude.ai and the Claude apps."